MCP resources, the Model Context Protocol server primitive that application code controls, can be put to work in at least two ways. One is fetching data that populates autocomplete options in the user interface. The other is retrieving content that augments a prompt with additional context. In both cases the app decides when to fetch the data and how to use it.